Only one kind of project ID is accepted when the Compliance API's remote session list is filtered by project: an ID from the new projects experience, which starts with `chan_`. Such IDs come from the project endpoints, where these projects show `is_coordinated` set to `true`. The filter, named `project_ids[]`, returns the named projects' sessions. It arrived on November 30, 2026 with coverage of the new experience, then in beta for Claude Enterprise organizations.